**The `org:admin` OAuth token for Claude API service account workspace endpoints**

The `org:admin`-scoped OAuth access token is the credential required by the three Claude API endpoints that add, list and remove a service account's workspaces. It can be obtained in two ways. One is this command:

```
ant auth login --scope org:admin
```

The other is a workload identity federation (WIF) rule. Admin API keys are not accepted for any of the three endpoints.